**I attached a second workspace to our shared EFS bucket and new objects keep appearing. That confirms it worked?**

It doesn't. With customer-owned storage for Enterprise Frontier Safeguards (EFS, in beta), the usual check after attaching a workspace is to send test requests and see new objects arrive in your bucket. That check stops being informative when another workspace already sends data to the same bucket: new objects then don't show that the change for the newly attached workspace took effect. In this situation, ask your Anthropic account team before you send real traffic to the second workspace, and send only test requests with no sensitive data until then.